The dictation page that Sofia built for a design-studio demo sometimes times out with a `504` when someone speaks for a long stretch, and users stare at an empty box until the whole recording is done. She asks whether cutting the audio into pieces would really help.

The Scribe skill in the partner-built Zoom plugin gives two reasons why chunked pseudo-streaming to Zoom Scribe works. Pseudo-streaming here means sending microphone audio as repeated short uploads. First, it lowers the chance of a frontend `504` on longer synchronous requests. Second, it gives incremental transcript updates without waiting for one long request.

Both reasons match Sofia's complaints, though the skill says the chance of a `504` is lowered, not removed. It also reserves the pattern for a lightweight browser demo or rough incremental transcript.